**Where the ACS URL, Entity ID and SCIM credentials for Okta come from**

While building the Okta app for Claude single sign-on (SSO), an admin has to enter an ACS URL, an Entity ID and, for SCIM provisioning, a set of credentials. Claude provides these values. A Console organization gets them by opening platform.claude.com/settings/identity, and a Team or Enterprise plan gets them at claude.ai/admin-settings/identity. Both are Identity and access settings pages, where starting SSO setup opens the WorkOS setup flow that provides the values. That flow should stay open alongside the Okta Admin console during the configuration.